**We use SCIM for Claude Enterprise, and some colleagues have had their email addresses changed. Anything to worry about before the move from Standard/Premium to Claude Enterprise seats?**

Two things deserve attention. Before migrating, confirm that every one of your Claude Enterprise users appears in your identity provider (IdP). With SCIM provisioning enabled, the IdP is the source of truth for user accounts, so the list there needs to be complete.

The email changes are the second risk. A Claude account is tied to the user's email address, which means that someone whose email has changed in the IdP could lose access to Claude. Review those colleagues' IdP entries ahead of the migration.